# The prompt cache across the life of a Claude conversation

Prompt caching lets the Claude API reuse a prompt prefix cached by a recent request, saving processing time and cost. A cached prefix lasts 5 minutes by default, and each use renews that lifetime without an extra charge. A 1-hour lifetime is also offered, at a higher cache write price. Several other Claude Platform features are designed around that cache, and three events in a long conversation show how.

**The instructions or tools need to change.** A mid-conversation system message introduces a system instruction at a later point, touching neither the top-level system prompt nor the cached prefix that precedes it. Tools have a counterpart in mid-conversation tool changes, which offer or withdraw tools while the tools array stays as it was. The cached prefix remains valid.

**An instruction is needed only briefly.** One variety of mid-conversation system message is turn-scoped. Its effect ends at the next user message. From then on it still sits in the history, but it renders nothing and adds no input token cost.

**A request is refused and moves to another model.** On some models, safety classifiers can decline a request. Such a classifier refusal is delivered as a normal response and not as an error, so the application finds it among its ordinary responses. If the request is retried on a different model, fallback credit bills the retry as if that model had handled the conversation from the start. The result is that you are not charged for the prompt-cache write a second time.